Lowering effort on a single Claude model beat splitting the job among workers whenever Anthropic tested, on earlier models, work that was one dependent chain or that fit one context without a long cost tail. The tests were DeepWideSearch and the harder BrowseComp set. Only two kinds of work reversed that result: work exceeding one context window, and routine work with a long cost tail. Those two mark where the orchestrator strategy (a frontier model delegating to cheaper ones) paid off.